**Worked example: two organizations and the `mcp__memory` entry in Claude Desktop on third-party (3P)**

Two hypothetical organizations each route Claude Desktop's inference through a provider they configure themselves, the arrangement Anthropic calls Claude Desktop on third-party (3P). Both run version 19.9903.0 or later. That matters because 19.9903.0 is the first version in which the `mcp__memory` entry works as a memory control. Anthropic announced the control on Dec 10, 2026, giving admins of such organizations a way to turn off Claude's memory outside Code.

*The first organization has never listed `mcp__memory`.* Its admin decides that Claude's memory outside Code should be off. The admin adds `mcp__memory` to the `disabledBuiltinTools` setting, and Claude's memory outside Code is turned off.

*The second organization listed `mcp__memory` earlier.* Its admin once wanted to block an MCP server named memory and put `mcp__memory` in `disabledBuiltinTools` for that purpose. On version 19.9903.0 and later, the old entry carries an added effect: it now also turns off Claude's memory outside Code. This organization reaches the same memory setting as the first one, although its admin changed nothing after the announcement and wrote the entry with a server in mind.

What decides the outcome in both cases is the presence of `mcp__memory` in `disabledBuiltinTools` on a supported version of Claude Desktop on third-party (3P). Whether the admin added it after Dec 10, 2026 to control memory, or beforehand to block an MCP server named memory, Claude's memory outside Code ends up turned off.